An event handler for a Claude API stream answers two different questions, and the Anthropic Python SDK puts the answers in different places. To learn what kind of block has just opened, the handler waits for a `content_block_start` event and reads `event.content_block.type`. To learn what kind of new content has just come in, it looks at a `content_block_delta` event and reads `event.delta.type`. A value of `thinking_delta` means the new content is in `event.delta.thinking`, and a value of `text_delta` means it is in `event.delta.text`.